To save memory, the author of a 3D-printing farm controller launches a fresh shell for every command Claude requests. Two things bother him: variables set in one step vanish by the next, and Claude never comments on a slicing job while it is running.

Both follow from how the Claude bash tool works on the Messages API. Session state is client-side, so maintaining the shell between turns is the application's responsibility. One bash process kept alive across tool calls preserves the working directory and environment variables, as this Python sequence expects:

```python
commands = [
    "cd /tmp",
    "echo 'Hello' > test.txt",
    "cat test.txt",  # The session is still in /tmp
]
```

The silence during slicing is a limitation of the tool, which has no streaming. Output reaches Claude only when the controller returns it as a `tool_result` block in the next request.